**Do a federation rule's scope and its service account's role add together?** *I assumed the token gets the union of both.*

It is the intersection. Workload Identity Federation on Claude Platform applies two limits. The service account's `organization_role`, either `developer` or `admin`, determines which scopes a rule can grant. The rule's `oauth_scope` is a ceiling that the minted token never exceeds.

| Rule `oauth_scope` | `organization_role` | Result |
| --- | --- | --- |
| `workspace:developer` | `admin` | Claude API access in the rule's workspace only |
| `org:admin` | `admin` | Full Admin API access, apart from a few requests |

In the first row the scope caps the token below the role. The second row needs that role: an `org:admin` rule must target an `admin` service account.